**Q: First time using Claude Cowork. What do I have to set up?**

Three things make up the setup of Claude Cowork: a working folder, connectors, and a permission mode. Cowork is Claude working directly with your files, folders, and apps, so settle these three before you hand over a task.

Setup also comes with a caution. Cowork acts on your behalf, reading and editing files and producing real outputs, so you should apply safe-working habits from the start. Those habits include reviewing Claude's plans and reviewing its outputs. The Claude Academy course "Introduction to Claude Cowork" teaches both the setup and the safe-working habits.